An event-planning product has a lead agent that hands venue research, catering and transport to other agents. One afternoon the catering agent heads off in the wrong direction. The developer wants to see what that particular agent is doing and stop its work.

Claude Managed Agents exposes this level of detail through session threads. In a multiagent session, where the session's agent hands work to other agents, each agent works in a thread. Four operations apply to threads: you can list, stream, interrupt and archive them.

The developer lists the threads to find the one where the catering agent works and streams it to follow the activity. Interrupting that thread deals with the wrong turn. Archiving is available for a thread that the product is finished with.